Renewal pods on Argo CD are the only part of a Helm install allowed to remain once a compromised MCP tunnel's Secrets are gone in Claude Enterprise. Check with the first command, and run the second when a failed setup Job or its pods are still there:

```bash
kubectl -n mcp-tunnel get pods,secrets
kubectl delete job,sa,role,rolebinding,netpol -n mcp-tunnel \
  --field-selector metadata.name=mcp-tunnel-setup
```

Under Argo CD, an object can survive that deletion. Use a tool such as `kubectl edit` to take off its finalizer, `argocd.argoproj.io/hook-finalizer`.